The sync interval setting on `EnvironmentWorker` doubles as an off switch for memory in self-hosted Claude Managed Agents sandboxes (beta). Give `memory_sync_interval` the value `None` in Python, `memorySyncIntervalMs` the value `null` in TypeScript, or `MemorySyncInterval` the value `-1` in Go. The worker then stops downloading and syncing memory stores. Reserve this for workers whose sessions attach no stores: a session that does have them runs without them, although its system prompt goes on describing them.